**Once Claude says my site's origin is allowed, I can drop the fallback button from my MCP App view, yes? And I assume a missing list means blocked.**

Neither holds. After `app.connect()` resolves, the view reads `app.getHostCapabilities()?.sandbox?.csp?.frameDomains`, the origins that Claude allowed it to embed, and picks one of three responses:

- **Empty, or not covering your site's origin:** show a fallback, for example a button that sends `ui/open-link`.
- **Missing:** Claude hasn't reported what it allowed. Load the `<iframe>` and leave the fallback visible.
- **Covering your site's origin:** load the `<iframe>` and still leave the fallback visible. Your site must also let Claude frame it.

The fallback therefore appears in all three cases.